A freight-rail scheduling vendor runs a Java batch that greets new engineers in team chat. To spot newcomers, it must read every person in the vendor's Anthropic organization, and the organization has grown well past what the developer once expected in one reply.

Claude Platform's Admin API covers this: it manages organization members, invites, workspaces and keys. In the Java SDK, from releases of August 26, 2026 on, members are listed with `client.beta().organization().users().list(params)`. Appending `.autoPager()` gives something a `for` loop can consume, and it fetches the following pages on its own.

```java
var params = UserListParams.builder().limit(10).build();
for (var user : client.beta().organization().users().list(params).autoPager()) {
    // compare with yesterday's list
}
```

Each step of the Java accessor is a method call with parentheses. An Admin API key (`sk-ant-admin...`) in `ANTHROPIC_API_KEY` is read automatically by the default client.